The `expires` time reported by `ant auth status` marks the point after which the `anthropic` Ruby gem, through at least version 2.22.0, starts failing with a 401 on an `ant auth login` sign-in. The gem reads that sign-in but never renews it. Passing the time does not ruin the sign-in, which is still good, so moving to an API key is the wrong response. One `ant` CLI command renews it:

```bash
ant models list
```